During code review, a site reliability engineer flags a colleague's agent: its `while True` loop handles "Claude is done" and "Claude wants a function run", and has no exit for anything else.

The fix is a third branch on `response.stop_reason`, the Claude API field that says why a response ended. The traditional tool calling loop in the Claude Cookbook's programmatic tool calling tutorial treats any value other than `end_turn` or `tool_use` as unexpected. It prints the value and leaves the loop, returning the first text block or, when none exists, a fallback string. In the Anthropic Python SDK, simplified to return only the text:

```python
else:
    print(f"\nUnexpected stop reason: {response.stop_reason}")
    final_response = next(
        (
            block.text
            for block in response.content
            if isinstance(block, (BetaTextBlock, TextBlock))
        ),
        f"Stopped with reason: {response.stop_reason}",
    )
    return final_response
```

The caller therefore always gets a string from this branch.